**`anthropic.messages.stream()` in the Anthropic TypeScript SDK**

`anthropic.messages.stream({ … }, options?)` starts a streaming request and returns a `MessageStream`. That object does three things. It emits events that handlers subscribe to with `.on()`, it has an async iterator for use in a `for await` loop, and it exposes helper methods that accumulate stream events into a convenient shape, such as a full message. The second argument, `options`, is optional.

```ts
import Anthropic from '@anthropic-ai/sdk';

const anthropic = new Anthropic();

const stream = anthropic.messages.stream({
  model: 'claude-sonnet-5-6',
  max_tokens: 1024,
  messages: [{ role: 'user', content: 'What are the first 3 prime numbers?' }],
});

const message = await stream.finalMessage();
```